To trace how Claude got from a request such as "set a reminder 177 days after January 1, 2050" to a finished reminder, a Claude API developer can read the messages in order. First comes what the user asked. Next is Claude's reply, which mixes explanatory text with tool use blocks requesting tool calls. The outputs of those tools appear as tool result messages, and later assistant messages pick up from them. This full sequence is the conversation history, or message flow, of a multi-tool conversation.